Before a team training session, an operations lead at a tutoring company wants a complete inventory of what her colleagues get when they add contractor-payment help to Claude. A vague summary will not do for her slides, so she needs every part by its exact name.

The Wingspan plugin for Claude includes a Wingspan connector and eight named components:

- `checking-payments` looks up what is owed and what happened to a payment.
- `connect` checks the connection and reports the signed-in identity.
- `creating-draft-payables` creates draft payment obligations, and nothing is paid.
- `finding-contractors` finds, filters and inspects contractors.
- `onboarding-contractors` adds, assigns and invites contractors.
- `outstanding` lists who has one named onboarding requirement outstanding.
- `troubleshooting-connection` diagnoses connection and permission problems.
- `using-wingspan-tools` holds the shared rules for every Wingspan tool call.